**Is it safe to set the unattended limit on a busy host in the middle of the day?**

*I want to add a no-connection limit on our Linux SSH host for Claude Desktop. I'm guessing it only affects sessions that start afterward, so nobody's current work is at risk?*

Current work is at risk. When you set or lower the limit, it reaches remote servers that are already running. Each Claude Desktop remote server that has already had no connection for longer than the new limit stops within two minutes and ends its Claude Code engines. Any turns those engines were running are lost. With a new 60-minute limit, for example, a server with no connection for three hours stops.

Tell your users first, and try the limit on a host where no one else has work running. The limit requires Claude Desktop 6.6395.0 or later on each connecting device.